# Worked example: a newcomer's first steps in MCP groups

Dana builds Model Context Protocol (MCP) servers and wants to contribute on two topics: transports and tool annotations.

She begins by seeing which groups exist. The working groups, which build solutions, are Core Primitives, File Uploads, Filesystems, Governance, Infrastructure, Inspector V2, Interceptors, MCP Apps, Progressive Disclosure, Registry, SDK, Server Card, Skills Over MCP, Tasks and Events, and Transports. The interest groups, which discuss problems, are Agents, Authorization, Enterprise, Financial Services, Scientific Computing, Security, and Tool Annotations. Her two topics match the Transports working group and the Tool Annotations interest group.

For each one, Dana opens the charter to learn the name of the Discord channel and joins it. She looks up the calls on meet.modelcontextprotocol.io and starts following each group's agenda and notes thread.

Before her first call she reads the MCP Antitrust Policy, since it governs every meeting of both kinds of group. On the Transports call she offers to take notes. Note-taking is one of the fastest ways into a group, along with preparing an agenda or facilitating a call.

After contributing to a few discussions, Dana wants her name on the Transports list as a Participant, so she asks one of the group's Leads. She also wonders about becoming a WG Member. A simple request does not grant that status; it follows a nomination process of its own.